The founder of a meal-kit subscription wins new customers easily, yet many cancel and few come back to order again. She asks what to change when attracting people is not the problem. The performance-report skill in Anthropic's Marketing plugin sorts marketing problems by funnel stage, and hers falls under the last of its five stages, Retention. The problem signals at that stage are high churn, meaning customers leaving, and low repeat engagement. The optimization levers that the skill lists for Retention are onboarding, email nurture, product experience and support. Levers such as budget, headlines and form length are listed under earlier stages, so her review would start with how new subscribers are brought on, emailed, served by the product and supported.